A Safety Monitoring Committee (SMC), as defined in the clinical trial protocol template of Anthropic's anthropics/healthcare repository, is a small group of experts who review data from a particular study. At least two members are independent of the protocol, and generally independent investigators and biostatisticians should be included. The SMC's primary responsibility is to monitor participant safety. It considers study-specific data as well as relevant background information about the disease, intervention and target population under study.